**Troubleshooting: a Create User Profile script does not carry over to Claude Platform on AWS**

*Situation.* A script registers end customers through `POST /v1/user_profiles` and stores each returned `id` (for example `uprof_011CZkZCu8hGbp5mYRQgUmz9`) to send on later requests for that customer. It was written for the Claude API and now has to run on Claude Platform on AWS. The original call is:

```bash
curl https://api.anthropic.com/v1/user_profiles \
    -H 'Content-Type: application/json' \
    -H 'anthropic-version: 2026-10-21' \
    -H "Authorization: Bearer $ANTHROPIC_API_KEY" \
    -d '{"external_user_details": {"account_status": "active", "country": "US", "entity_type": "business", "onboarded_at": "2024-11-02T08:15:00Z", "reference_id": "user_12345"}, "metadata": {}, "name": "Example User"}'
```

*Check the host.* On AWS the address is `https://aws-external-anthropic.$AWS_REGION.api.aws/v1/user_profiles`, so `AWS_REGION` must be set. The same variable appears again in the signing option.

*Check the credentials.* The AWS form of the request drops the bearer API key. It is signed with AWS SigV4: `--aws-sigv4` names the region and `aws-external-anthropic`, `--user` supplies the access key ID and secret access key joined by a colon, and `x-amz-security-token` carries the session token.

*Check the workspace.* The AWS request adds an `anthropic-workspace-id` header that the original call did not have.

*Leave the rest alone.* The JSON body, the content type and `anthropic-version: 2026-10-21` stay as they were. The converted call is:

```bash
curl https://aws-external-anthropic.$AWS_REGION.api.aws/v1/user_profiles \
    -H 'Content-Type: application/json' \
    -H 'anthropic-version: 2026-10-21' \
    --aws-sigv4 "aws:amz:$AWS_REGION:aws-external-anthropic" \
    --user "$AWS_ACCESS_KEY_ID:$AWS_SECRET_ACCESS_KEY" \
    -H "x-amz-security-token: $AWS_SESSION_TOKEN" \
    -H "anthropic-workspace-id: $ANTHROPIC_AWS_WORKSPACE_ID" \
    -d '{"external_user_details": {"account_status": "active", "country": "US", "entity_type": "business", "onboarded_at": "2024-11-02T08:15:00Z", "reference_id": "user_12345"}, "metadata": {}, "name": "Example User"}'
```